**`isClaudeCodeForDesktopEnabled`**

`isClaudeCodeForDesktopEnabled` is the Claude Desktop on third-party (3P) configuration key that turns off Code, the embedded Claude Code interface. Code is on by default. Setting the key to `false` means that users can no longer open Code. The change leaves the Claude tab unaffected. To keep Code off only some devices, set the key in the configuration that is deployed to those devices.